`/model`, `/effort`, `/fast`, `/color`, and `/rename` work from mobile and web in a Claude Code Remote Control session when you pass the value as an argument. For `/model` and `/effort`, that argument takes the place of the picker or slider shown in the terminal. For `/fast on` in server mode or the Desktop app, use the **Fast mode** switch at claude.ai/code instead.

```text
/model sonnet
/effort high
```